**Q: I removed `model` from our managed settings, but people's new Code sessions in Claude Desktop keep opening on the old model. What did I miss?**

Removing the key is only part of the job. There are two steps:

1. Remove the `model` key from each managed source that sets it, and have users restart Claude Desktop.
2. Have each user pick a model before sending a session's first message, in each folder they use.

Until a user makes that pick, new sessions can still start on the model you removed. Also check whether your organization default model overrides user selection. If it does, sessions start on that default when the user can select it, until you turn the override off.